A paralegal is about to delete clause 14 from a licensing agreement and worries that other clauses mention it. He also wants to know which provisions clause 14 itself points to. These are questions about cross-references, the places where one part of a contract refers to another. The Definely plugin in the Claude marketplace lists two tools for them:

```
find_where_this_section_is_referenced
find_cross_references_in_this_section
```

By their names, the pair looks in opposite directions. `find_where_this_section_is_referenced` addresses his first worry, the places that refer to the section. `find_cross_references_in_this_section` addresses the second, the references found inside the section. Definely's listing says that its MCP server, which offers these tools to AI assistants, can validate cross-references and can be used to catch broken links and inconsistencies in an agreement.